A data engineer logs in to a lab server over SSH, starts `claude` there, and connects it to his phone. When he shuts his laptop and the SSH connection ends, the phone shows the session as offline.

The cause is how Remote Control in Claude Code works. It links claude.ai/code or the Claude mobile app to a session, but that session is a local process on the machine where it was started. Closing the terminal, quitting the Desktop app or VS Code that runs the session, or stopping the `claude` process in any other way takes the session offline until it is brought back.

For a terminal on a remote machine, he should start `claude` inside `tmux` or `screen`, which keeps the session running after he disconnects from SSH:

```bash
tmux
claude
```